The Claude API's Delete Session Resource endpoint (beta, for Managed Agents) can be called with curl against `api.anthropic.com`:

```bash
curl https://api.anthropic.com/v1/sessions/$SESSION_ID/resources/$RESOURCE_ID \
    -X DELETE \
    -H 'anthropic-version: 2026-10-21' \
    -H 'anthropic-beta: managed-agents-2026-04-01' \
    -H "Authorization: Bearer $ANTHROPIC_API_KEY"
```

The API key is passed as a Bearer token in the `Authorization` header. No request body is sent, and the session and resource IDs are both in the URL.